**MCP prompt**

A prompt, in the Model Context Protocol (MCP), is a parameterized message template provided by a server. The host surfaces it as a slash command or a menu item. The user picks it and fills in its arguments, and the resulting messages land in the conversation. This makes the prompt the user-controlled primitive of MCP. The description comes from the reference on resources and prompts in the `build-mcp-server` skill of Anthropic's `mcp-server-dev` plugin.